The General Skill 5-Minute Preflight Runbook, part of the Zoom plugin for Claude in Anthropic's knowledge-work-plugins repository, sets a rule for where a Zoom integration's credentials live. Its wording is: "Keep credential storage server-side; only expose short-lived tokens to clients." The rule appears in the runbook's step on confirming required credentials, next to the checks on OAuth model selection and scopes.